# Five misconceptions about Claude Platform on AWS

Developers who know Amazon Bedrock, where AWS runs the inference stack, often carry assumptions over to Claude Platform on AWS, which Anthropic operates.

**"Model IDs need an ARN or an `anthropic.` prefix."** They take neither. An ID like `claude-sonnet-5-6` is written exactly as on the first-party Claude API, and context windows match the first-party sizes as well.

**"Each new feature waits for an AWS integration."** The platform uses Claude API endpoints directly and Anthropic runs both sides, so most new features and beta headers appear with no separate integration step. Parity holds apart from the documented feature limitations. Betas are requested with the ordinary `anthropic-beta` header.

**"It handles only plain messages."** All tool use capabilities work, along with the code execution tool in Anthropic's managed sandbox, SSE streaming, batch processing and the Files API. Custom and pre-built Agent Skills use the Claude API's `container.skills` parameter, and the four pre-built ones (PowerPoint, Excel, Word, PDF) are ready without additional setup.

**"Thinking and caching code must be rewritten."** Adaptive thinking and the effort parameter keep their Claude API parameters, as does extended thinking on models that support it. Prompt caching covers tools, system prompts and message history, with the 5-minute TTL, the 1-hour TTL and automatic caching all offered.

**"The Compliance API is usable from the start."** Someone has to switch it on in the Claude Console first, holding both the Admin role and the `UpdateComplianceSettings` IAM action. From then on, AWS credentials can read its Activity Feed and use the Safety Cases API, which is in beta.